A freelance web developer writes a short guide for her clients on what Claude Code's usage warnings mean. Her draft talks about the "session limit", yet the message on her screen now uses different words, and her editor shows a time of day when usage comes back.

Both differences arrived in Claude Code 2.1.312. Usage limit messages now call the 5-hour window the "5-hour limit", the window that used to be called the "session limit". The VS Code extension changed in the same release: it shows usage limit resets as a clock time, for example "Resets at 3:10 PM", and it also says "5-hour limit". She replaces "session limit" with "5-hour limit" in her guide and describes the reset in VS Code as a clock time.